Claude Cowork built an interactive dashboard from the results of a 4,000-account scoring run at the request of Anthropic sales leader Travis Bryant. Each account executive (AE) clicks into their territory's pie slice and sees their accounts ranked by score, with the rationale generated for each scoring dimension. Hovering over an account surfaces potential use cases and comparable case studies for prospecting. Bryant says the dashboard turned the scores from a data exercise into a working sales tool.